**Deleting a vault from the command line at `api.anthropic.com`**

With a vault ID stored in `VAULT_ID` and an Anthropic API key stored in `ANTHROPIC_API_KEY`, one curl command removes the vault:

```bash
curl https://api.anthropic.com/v1/vaults/$VAULT_ID -X DELETE \
    -H 'anthropic-version: 2026-10-21' \
    -H 'anthropic-beta: managed-agents-2026-04-01' \
    -H "Authorization: Bearer $ANTHROPIC_API_KEY"
```

The `-X DELETE` flag selects the HTTP method, and the `Authorization` header carries the key. The other two headers set the version to `2026-10-21` and the beta value to `managed-agents-2026-04-01`. This request reaches the Claude API's beta Delete a Vault endpoint.